An administrator at a small consultancy on Claude's Team plan keeps hearing the same complaint before client deadlines: an analyst is midway through a report when Claude stops, and the work sits until the allowance comes back. What the analysts are hitting is the session limit, which resets every five hours, or a weekly limit, which resets once a week. Usage credits address this. With usage credits enabled, work continues on credits instead of stopping when either limit is reached. They can be purchased on paid plans, including Pro, Max, Ultra, Team, and seat-based Enterprise plans; on a usage-based Enterprise plan, usage is based on consumption. A length limit, which caps how long a single conversation can become, is a separate matter, handled with a new chat or a project.